**One model our team depends on failed the Auto mode review test on Bedrock Mantle. If that isn't fixed by February, what should we do?**

Turn off **Allow Auto mode**, the `autoModeEnabled` key in Claude Desktop's configuration. That is the step to take if your provider doesn't review actions for a model your users need by the time Claude Code's built-in safety check ends on February 16, 2027, at 10 AM Pacific Time (18:00 UTC). Without any review, an Auto mode action that needs one waits for a user's approval or doesn't run.

Switching the setting off removes Auto mode from both the Claude tab and the Code tab. The removal takes effect for each user once that user quits and reopens Claude Desktop.